A legal operations analyst finds that two dozen vendor contracts come up for renewal in the next three months. Scrolling through long tables makes it hard to see the spread of deadlines or to sort by cost.

The renewal-tracker skill in the commercial-legal plugin of Anthropic's claude-for-legal repository provides for this. When the renewal register has more than about 10 renewals in the reporting window, or any time the user asks, the skill tells Claude to offer a dashboard. The offer is shaped for renewal data: counts by urgency tier (red, orange and yellow), a timeline of cancel-by dates, and a sortable register showing counterparty, renewal date, annual dollar value and owner.

With two dozen renewals the analyst is past the threshold. A colleague with only a handful in the window can still get the offer by asking.